**Q: I pulled one of our Claude Managed Agents deployments into Terraform and `schedule` came back null. I take it that means nothing triggers it on a timer and it only runs manually?**

A: That reading is right. On the `anthropic_beta_deployment` data source in the Anthropic Terraform provider, the read-only `schedule` attribute is a recurring cron schedule. Its presence enables scheduled execution, and null means the deployment is manual-only. A schedule is an optional part of a deployment, the configured instance of an agent that also binds an environment, credentials and initial events. When a schedule exists, its cron variant includes computed timestamps for the next fire times and for the last run.